**Error results for unimplemented or disabled browser members**

An error result is a `tool_result` with `is_error: true` and a text description. With the Claude API's browser use tool (`browser_toolset_20260801`), it is the right answer when Claude names a member tool (an individual browser action) that your executor, the browser-driving code, doesn't implement, or one that you disabled. The block should be answered, never dropped. A Python dispatcher can raise for such names so that the calling loop converts the exception into an error result:

```python
raise ValueError(f"Unknown or unimplemented member: {name}")
```